**There's a `conflicting_memory_id` in the error I got back. What am I supposed to do with it?**

Use it as the ID of the memory that is in your way. In Claude Managed Agents (beta), `memories.create` makes a new text document at a `path` inside a memory store. When another memory already occupies that path, the call returns `409` with `memory_path_conflict_error`, and `conflicting_memory_id` identifies the occupant.

Creating at the same path again won't change that memory. If you meant to replace its text, call UpdateMemory with the ID from the error:

```
POST /v1/memory_stores/{memory_store_id}/memories/{memory_id}

{"content": "<new text>"}
```

If you wanted a separate document, create it at a path that is free.